An example DCF model rubric for a Claude Managed Agents outcome (beta) shows criteria that ask the agent to state or justify its assumptions and methods. A rubric is the markdown document against which a grader scores the artifact. Its Discount Rate and Terminal Value sections include these lines:

```markdown
## Discount Rate
- WACC is calculated with stated assumptions for cost of equity and cost of debt
- Beta, risk-free rate, and equity risk premium are sourced or justified

## Terminal Value
- Uses either perpetuity growth or exit multiple method (stated which)
```